**Questions Go developers ask about optional fields in Claude API responses**

*Why can't I compare a response field to `nil`?* The Anthropic Go SDK declares every field of a response struct as an ordinary value type, such as `string` or `int`, with no pointers or wrappers. Facts about each property live in a separate field named `JSON`, whose members are `respjson.Field` values. This illustrative type shows the layout:

```go
type Animal struct {
	Name   string `json:"name" api:"nullable"`
	Owners int    `json:"owners"`
	Age    int    `json:"age"`
	JSON   struct {
		Name        respjson.Field
		Owners      respjson.Field
		Age         respjson.Field
		ExtraFields map[string]respjson.Field
	} `json:"-"`
}
```

*So how do I know whether `res.Age` holds real data?* For an `Animal` named `res`, call `res.JSON.Age.Valid()`. It returns true when three things hold together: the property was present, it wasn't `null`, and it unmarshaled successfully. When it returns false, `res.Age` is `0`, the zero value of its type.

*`Valid()` is false. Did the API send `null` or leave the key out?* `.Raw()` answers that by returning the raw JSON value. An explicit null comes back as `"null"`, which equals `respjson.Null`. A missing key comes back as `""`, which equals `respjson.Omitted`. For a body of `{"owners": 1, "name": null}`, `res.JSON.Owners.Raw()` is `"1"`.

*The API returned a property that the struct has no field for. Is it lost?* No. The `ExtraFields` map inside `JSON` holds every response property that the struct doesn't specify, which helps with API features that the SDK doesn't include yet:

```go
body := res.JSON.ExtraFields["my_unexpected_field"].Raw()
```